`client.files.list().data` is a first-page view of the Claude Files API in the Anthropic Python SDK. Code that reads `.data` sees no file beyond that page, so the attribute belongs only in programs that want the first page alone. The list result itself is iterable, and looping over it makes the SDK auto-paginate across all pages.

```python
first_page = client.files.list().data   # first page only

for f in client.files.list():           # every page
    print(f.id)
```

With SDK 0.124.0 or later, `client.files` is called without a beta header, because the Files API is out of beta.